# Choosing the Get Deployment Run request for your platform

Get Deployment Run is a beta endpoint that fetches the record of one Claude Managed Agents deployment execution. The host, the credentials and the place where a workspace is named depend on your platform. Two headers stay constant across the three example requests: `anthropic-version: 2026-10-21` and `anthropic-beta: managed-agents-2026-04-01`.

| Platform | Credentials | Workspace in the example |
|---|---|---|
| Claude API | API key as bearer token | not given |
| Claude Platform on AWS | SigV4 signing | `anthropic-workspace-id` header |
| Google Cloud (Anthropic managed) | gcloud access token | URL path |

**If you call the Claude API with an Anthropic API key**, use the shortest form:

```bash
curl https://api.anthropic.com/v1/deployment_runs/$DEPLOYMENT_RUN_ID \
    -H 'anthropic-version: 2026-10-21' \
    -H 'anthropic-beta: managed-agents-2026-04-01' \
    -H "Authorization: Bearer $ANTHROPIC_API_KEY"
```

**If you work on Claude Platform on AWS**, send the request to a regional host, sign it with AWS credentials and pass the workspace as a header:

```bash
curl https://aws-external-anthropic.$AWS_REGION.api.aws/v1/deployment_runs/$DEPLOYMENT_RUN_ID \
    -H 'anthropic-version: 2026-10-21' \
    -H 'anthropic-beta: managed-agents-2026-04-01' \
    --aws-sigv4 "aws:amz:$AWS_REGION:aws-external-anthropic" \
    --user "$AWS_ACCESS_KEY_ID:$AWS_SECRET_ACCESS_KEY" \
    -H "x-amz-security-token: $AWS_SESSION_TOKEN" \
    -H "anthropic-workspace-id: $ANTHROPIC_AWS_WORKSPACE_ID"
```

**If you use Google Cloud, Anthropic managed**, place the project and workspace in the URL ahead of `/invoke`, and get the bearer token from gcloud:

```bash
curl https://claude.googleapis.com/v1/projects/$ANTHROPIC_GOOGLE_CLOUD_PROJECT/locations/global/workspaces/$ANTHROPIC_GOOGLE_CLOUD_WORKSPACE_ID/invoke/v1/deployment_runs/$DEPLOYMENT_RUN_ID \
    -H 'anthropic-version: 2026-10-21' \
    -H 'anthropic-beta: managed-agents-2026-04-01' \
    -H "Authorization: Bearer $(gcloud auth application-default print-access-token)"
```

All three URLs end in `/v1/deployment_runs/$DEPLOYMENT_RUN_ID`. The AWS host includes your region, whereas the Google Cloud path uses `locations/global`.